A locksmith asks whether his overnight report could simply list every message in the order it arrived. He admits that he reads the top few lines and then starts making calls.

That habit is why the speed-to-lead skill in Anthropic's Small Business plugin rules out such a layout for its digest, the report from a scheduled run. The skill warns that the digest must not become a list of everything that happened with no sorting, because the owner reads the first section and acts on it. If hot leads, the ones that need the owner now, are buried in a chronological list, the skill says the digest has failed at its only job.

Its rule is "Hot first, always," even when that is the only section with anything in it. A hot lead that arrived last would still top the locksmith's report.